`prompts/canopy/BUILD_PLAN.md` is a specification file in Anthropic's GitHub repository anthropics/riv2025-long-horizon-coding-agent-demo, which was built for the AWS re:Invent 2025 demo and is now archived and unmaintained. The file describes Canopy, a JIRA-like project management application, for an autonomous coding agent to build. Among the pages and interfaces it lays out are a sprint planning view, a roadmap view, a reports dashboard, project settings, global search, user profile settings and a keyboard shortcuts reference.